An IT help desk lead has just added four sample tickets with his team's answers to a Claude prompt on Claude Platform. To check it, he pasted one of those same tickets back in as the new message, and the answer looked right. He wonders whether that is enough before his team starts using the drafts.

To test a prompt that contains examples, he should send it a few times, each time with a message that isn't in the examples. For every reply, he checks two things. First, the format and tone should be what he wanted. Second, Claude should not have made anything up or copied other details from the examples.

He pulls three fresh tickets from the queue and runs each one. In the replies, he looks for invented steps and for names or device details carried over from his samples.